Lucia builds a research helper for a museum's curators. They want to ask about scanned photographs and PDF catalogues, see where an answer came from, and reuse the same long reference text across many requests. She has been hunting for each capability separately. The "Features of Claude" module in the Claude Academy course "Building with the Claude API" gathers these topics in one place. It covers extended thinking, image support, PDF support, citations, prompt caching, and code execution with the Files API. Prompt caching gets three lessons: Prompt caching, Rules of prompt caching, and Prompt caching in action. Lucia can take Image support and PDF support for the curators' files, Citations for tracing answers, and the caching lessons for the repeated text. The Quiz on features of Claude ends the module.